A mobile game team runs a nightly terminal job that asks Claude for quest descriptions. The Claude API returns a complete response object, but the job needs only a piece of it. The developer has been piping every `curl` result through `jq`, a separate JSON-processing tool, and each new build machine has to have `jq` installed first.

Switching to the `ant` CLI, Anthropic's command-line tool for the Claude API, removes that dependency. `ant` includes a `--transform` query that extracts fields from the response, using GJSON transforms. The extraction happens inside `ant`, so a tool like `jq` is unnecessary.

A call to `ant messages create` returns the full API object, with fields such as `content`, `stop_reason` and `usage`. The developer adds `--transform` with a GJSON query to pick out the field that the job needs.